Kenji has just taken over identity administration at a logistics firm. Some access groups in the company's Anthropic organization were made by hand, and others arrived from the company's sign-in system. He wants to tell which is which without asking his predecessor.

The answer is in `source_type`, a read-only String on the `anthropic_rbac_group` data source of the Anthropic Terraform provider (`anthropics/anthropic`, public beta). The data source reads one RBAC (role-based access control) Group by its `rbac_group_id`, and `source_type` records how that group was created. It has two available values:

- `"direct"` marks a group that was created directly, for example in the organization's admin settings.
- `"scim"` marks a group that was provisioned by the identity provider.

Kenji reads each group by its ID and sorts the results on this attribute, placing the `"scim"` groups on one list and the `"direct"` groups on the other.